The standalone version of Claude Design closed on December 14, 2026. Projects that haven't moved yet can be moved or downloaded from the Artifacts page in Claude. Two warnings apply. With the HIPAA-ready configuration, moved projects and design systems aren't covered under the organization's BAA (business associate agreement), so protected health information (PHI) must stay out of them. Also, when the organization has a retention period that covers artifacts, a project or design system that moves to Claude, or has already moved, can be permanently deleted if nobody opens it for that period.